A question about this week's news calls for information that is current. Anthropic gave Claude a way to reach such material through the Claude API on May 7, 2025, with a launch that opened access to up-to-date information from the web. The feature released on that date was the web search tool.